A market-research firm has summarized survey answers for some time under an older zero-retention arrangement with Anthropic. A developer there now wants to move to a more capable model and finds that the arrangement offers a narrower selection than expected.

The older arrangement is Legacy ZDR (Zero Data Retention), and limited model and capability access is one of its properties. It also has no automated safety monitoring, and Sealed Safety Data, the encrypted prompts, responses and model reasoning, is not retained.

Enterprise Frontier Safeguards (EFS), in beta for eligible organizations, differs on each point. It gives access to Claude's most capable models, such as Claude Fable 5.2. Traffic is checked by automated safety monitoring run by Anthropic, and Sealed Safety Data is stored in a bucket in the firm's cloud account. EFS is still ZDR, since Anthropic doesn't retain the prompts and responses.